**`event.error.message`: report it and continue**

`event.error.message` holds the text of a `session.error` event in Claude Managed Agents. When the session has async tools, the agent calls its tools from scripts that Anthropic's servers run, and those scripts can stay open after the error. A Python client therefore prints or logs the message and goes on to the next event without leaving its loop.

```python
for event in stream:
    if event.type == "session.error":
        print(f"Session error: {event.error.message}")
        continue  # scripts can stay open
```